**I was planning to treat a newer `updated_at` on `anthropic_beta_claude_tag_slack_workspace` as proof that someone edited a setting. That works, doesn't it?**

It doesn't. In this data source from the Anthropic Terraform provider, `updated_at` is the time Claude Tag's record of the Slack workspace last changed. It moves on every change to a setting, but it can also move when something changes that no response holds. A later value tells you to read the workspace again; it does not tell you that a setting changed.

There is a gap in the other direction as well: attaching or detaching a Bundle does not by itself move `updated_at`.